**Q: How can I tell from a Messages API response whether Claude wants to run a tool or simply answered?**

Look at `stop_reason` and at the content blocks. The Claude Cookbook "Tool choice" notebook (published May 15, 2024) printed both kinds of response from `claude-haiku-5-5` using the Anthropic Python SDK. When the model asked to call a tool, the response had `stop_reason='tool_use'` and contained a `ToolUseBlock`, a content block of type `'tool_use'` carrying an id, the tool's name and its input:

```
ToolUseBlock(id='toolu_01...', input={'num1': 4, 'num2': 2}, name='calculator', type='tool_use')
```

When the model replied in text and called nothing, the response had `stop_reason='end_turn'`. Claude Haiku 5.5 may put a thinking block ahead of either kind of block, so find blocks by their type and not by their position.